A finance manager at a design studio has been posting reminders asking contractors not to pick the highest effort setting in Claude for routine work. The reminders get ignored. Because the studio is on a Claude Enterprise plan and the contractors have a custom role, an admin can enforce the limit instead.

The control is a per-model cap on the maximum effort level that members of the role can select. The admin goes to Organization settings > Roles, opens the contractors' role and selects the Models tab. Clicking the gear icon next to a model opens the choice of level. Since the cap is set per model, the admin repeats this for each model that should be limited. Without this configuration, new roles can use models at any effort level. Role changes may take up to 15 minutes to take effect, and members may need to refresh their browser.